**Seeing what fills the Claude Code context window**

To find out what is taking up the context window in a Claude Code session, run `/context`, which draws usage as a colored grid. Alongside it come suggestions that cover memory bloat, tools that are heavy on context, and capacity warnings. A conversation that has outgrown the window gets a warning with the size of the overage and the command to free space. If the item-by-item breakdown appears collapsed, as happens in fullscreen mode, `/context all` shows it expanded.